A veterinary clinic's intake assistant, built on the Claude API, stores each reply from Claude along with its thinking blocks, the response content that holds the model's reasoning. Before launch, the developer sketches a filter that would decide which old blocks to cut from the history on every call, and wonders what rule it should follow.

No filter is needed. When thinking blocks are sent back, the model in use sets which of them remain in the context, and the developer doesn't have to remove any. Claude Sonnet 5.6, for instance, keeps thinking from all earlier turns by default, whereas Claude Haiku 4.5 keeps only the turn in progress. The assistant can send its history with the blocks included. If the default doesn't suit the clinic's conversations, thinking block clearing changes it in either direction.